**Metrics readable from a neighboring pod**

A media company runs a video-captioning agent in a Kubernetes cluster shared with other teams. After enabling monitoring, a platform engineer finds that an unrelated pod can fetch the agent server's metrics without logging in.

The company deployed self-hosted Claude Managed Agents with the server Helm chart and turned on the Prometheus metrics endpoint through that chart. In that case the endpoint listens on port 9464 of every server pod. This differs from setting `OTEL_METRICS_EXPORTER` to `prometheus` with no address, which listens on `localhost:9464` for the same machine only.

Because the endpoint asks for no credential, anything with a route to a pod's address can reach it, unless a NetworkPolicy blocks that traffic. The engineer's fix is a NetworkPolicy that blocks traffic to port 9464 on the server pods from everything except the metrics scraper.